**Q: The quickest route is to paste in my own API token for a Claude Tag connector. Or we have an old shared bot key lying around. Either okay?**

Avoid both. The credential you connect becomes Claude's account in that tool, and anyone in a Slack channel where the connector applies can use it through Claude. If you connect your personal login, those channel members can use your access by asking Claude.

Connect a dedicated identity that you control instead. Create it specifically for the agent in each tool, and don't reuse a shared bot key. The form varies by service: it may be a service account, a dedicated user seat, a virtual user or an IAM principal.